**Authenticating Admin API calls from a Claude Enterprise organization**

Which key authenticates an Admin API request depends on the kind of organization making it. Claude Console organizations can provision a Console Admin API key, but a company on Claude Enterprise follows a different route. To automate member and invite management there, go to claude.ai and create the credential meant for that organization type: the Enterprise Admin API key.